Interpreting QC metrics and results, keeping watch on analyses and downloading their output, and processing multiple samples as a batch are all tasks that researchers commonly bring to Claude. So is pipeline setup, whether a Cell Ranger count analysis or a Cell Ranger multi analysis with multiplexing. These make up the common uses of the 10x Genomics extension, installed in the Claude Desktop App.